**What stops Cox's autonomous sales agent from burning money on ads?**

Cox Communications and Accenture added guardrails to their go-to-market agent in four areas: brand, action, profitability, and spend. The agent, in pilot as of Anthropic's June 29, 2026 case study, generates and places ads through Amazon Ads as it moves prospects toward a contract.

Katherine Mohrig, who leads the Cox engagement at Accenture, gave an example of the limit: "You can't spend $10,000 on Amazon ads to acquire this customer who will spend $1,000 total." Within such bounds the agent has discretion. As she put it, "the agent can choose to place an ad if it believes that will further its goals, and it will generate content for that ad."